**Describing a lookup with one required and one optional parameter to Claude**

Suppose your code can report current weather. It always needs a city and state, and it can also take a temperature unit, either Celsius or Fahrenheit. In the Claude Messages API, you express this with an object schema under `input_schema`: put `location` in the `required` array, leave `unit` out of it, and restrict `unit` with an `enum`. The Python dictionary below is the resulting entry for the `tools` parameter, a client tool named `get_weather`.

```python
weather_tool = {
    "name": "get_weather",
    "description": "Get the current weather in a given location",
    "input_schema": {
        "type": "object",
        "properties": {
            "location": {
                "type": "string",
                "description": "The city and state, e.g. San Francisco, CA",
            },
            "unit": {
                "type": "string",
                "enum": ["celsius", "fahrenheit"],
                "description": "The unit of temperature, either 'celsius' or 'fahrenheit'",
            },
        },
        "required": ["location"],
    },
}
```